**Loading a directory's configuration without resuming**

After switching directories in Claude Code, a user no longer has to wait for `--resume` to pick up what the destination defines. Its skills, agents, hooks and project settings apply immediately, and so do its `.mcp.json` servers, which remain behind the usual approval prompt. This immediate loading was an improvement to the `/cd` command in Claude Code 2.1.246.